**Getting a Word copy of a document made in Claude Docs**

A developer writing a script that needs Claude Docs content as a file gained an option on October 8, 2026: the document could be downloaded in Word format. Anyone building on it should keep in mind that the feature was introduced as a beta. The interface that provides these Word downloads of Claude Docs documents is the Compliance API.